After a city-council tracker uploads meeting minutes to Claude Platform's Files API, its developer tries pasting the returned ID into the prompt text. The way to reference an uploaded PDF or text document is a `document` content block whose `source` has type `file`. It sits in the user message beside a text block holding the prompt.

```typescript
const response = await client.messages.create({
  model: "claude-opus-5-6",
  max_tokens: 16000,
  messages: [
    {
      role: "user",
      content: [
        { type: "text", text: "List the votes taken at this meeting." },
        {
          type: "document",
          source: { type: "file", file_id: uploaded.id },
        },
      ],
    },
  ],
});
```

Here `uploaded` is the object returned by `client.files.upload` in the TypeScript SDK (0.119.0 or later, no beta header). The minutes are billed as input tokens when used in the message. The Files API is not available on Amazon Bedrock or Google Vertex AI.